**What another mod can do to your controls**

Text typed into an `Input` drawn by your Claude Code mod is visible to another mod's hook, which may rewrite it or prevent your callback from being called. That other mod has no method in the mods API for pressing your buttons, however. The access comes from the order of operations: ahead of your callback, Claude Code fires `ui.press`, `ui.input`, or `ui.select`, placing the control's key in `e.element`, and hooks from other mods can run for that event.